Extending a file's lifetime by another week, renaming it, or swapping in revised text are all impossible once that file is stored for use with Claude. The Claude Files API treats uploads as immutable, with the expiration locked at upload time. A revised document therefore becomes a fresh upload with its own unique `file_id`, and the outdated copy is removed with `DELETE /v1/files/{file_id}`.